A board meeting is a week away, and the chief executive of an early-stage startup needs financial figures for her slides. She asks her assistant to find out what an accounting add-on for Claude offers for producing reports.

The assistant checks QuickStart, a plugin in the Claude marketplace described as "AI-powered accounting". Reporting is one of the areas that its listing says it brings into Claude, and five of its tools are for reports:

```
report_catalog
describe_report
configure_report
report_filter_values
run_report
```

Going by the names, they concern a catalog of reports, a description of a report, its configuration, the values for its filters, and running it. The assistant sends these five names to the chief executive along with the listing's address, claude.com/marketplace/plugins/quickstart, where the "Add to Claude" button is.